Late in a tour, a band's manager asks Claude to tidy the group's social accounts through Bolta: answer a fan, line up next week's announcement and remove an outdated post. He wants to know at which moments Claude is supposed to stop and check with him.

The bolta-checks skill, part of the "Bolta for Social Media checks" plugin in the Claude plugin marketplace, states its trigger. It is meant to be used when Claude is about to call a Bolta tool that performs actions such as posting, replying, reacting, approving, scheduling, turning a post down or deleting. The check comes before the tool call, and the skill tells Claude to ask the user at that point. The manager's three tasks match replying, scheduling and deleting, so each falls under the skill.